During an outage of their prompt-screening service, a developer at an ad agency replaced the signing secret while troubleshooting. The service was repaired soon after, yet hours later Claude still wasn't calling it.

Claude Enterprise Inference hooks have a circuit breaker that stops enforcement after sustained failures from your AI security server, the endpoint issuing allow or deny verdicts. Anthropic normally probes the server and resets the breaker automatically, but only while settings are unchanged since the trip. Changing any Inference hooks setting, including rotating the signing secret, ends those recovery checks. The agency now has to turn **Enforce verdicts** back on itself, once the server is fixed.

Automatic recovery also applies only to trips. Had the developer switched **Enforce verdicts** off by hand, enforcement would stay off until someone turned it on again.